**A colleague says Claude in PowerPoint asked her to pick between a few options before it built her deck. I went through the traces in our collector and there's no sign of the question or her pick. Did I filter it out by accident?**

Your filter isn't the cause. When you reconstruct a Claude for M365 session (Claude for Excel, PowerPoint, Word, or Outlook) from the spans sent to a custom OpenTelemetry collector, the record omits the clarifying questions that Claude asks with answer choices. It omits the user's answers as well.

What you can still see for that turn is the prompt on the `agent.query` root span and the tool calls recorded as `agent.tool_execution` spans beneath it.